**Getting Claude Desktop to standard users on Windows**

A standard Windows user receives Claude Desktop at their next Windows sign-in after an administrator has provisioned the app for all users of that device. The administrator's involvement is needed because the installation itself calls for administrator rights. For a rollout of Claude Desktop on third-party (3P), meaning Claude Desktop running with a managed configuration for third-party inference, the thing being provisioned on each Windows device is the `.msix` package.